**Q: For denial letters in the Prior Authorization Review skill, I assume there's a separate placeholder for each reason and another for the explanation text?**

There is just one. Denial letter templates in the Prior Authorization Review skill (anthropics/healthcare) have a single placeholder of their own, `[DENIAL_REASONS]`. The skill replaces it with a formatted list of the specific denial reasons, with explanations included. The placeholders common to all letters, such as `[MEMBER_NAME]` and `[POLICY_ID]`, are available in a denial template as well.

```
Member: [MEMBER_NAME]
Policy: [POLICY_ID]
Reasons for denial:
[DENIAL_REASONS]
```

In the skill's default mode, the AI recommends only APPROVE or PEND and never DENY. Users may accept, reject or override any recommendation with documented justification.